**What information do I actually get about an organization invite when the Claude API lookup succeeds?**

The example 200 response for Get Invite (`GET /v1/organizations/invites/{invite_id}`), which retrieves an invite by ID, shows ten fields: `id`, `accepted_at`, `created_by`, `email`, `expires_at`, `invited_at`, `rbac_group_ids`, `role`, `status` and `type`. Here is that example in full:

```json
{
  "id": "invite_015gWxCN9Hfg2QhZwTK7Mdeu",
  "accepted_at": "2019-12-27T18:11:19.117Z",
  "created_by": {
    "type": "user_actor",
    "user_id": "user_01WxYzAbCdEfGhJkMnPqRsTu"
  },
  "email": "user@example.com",
  "expires_at": "2024-11-20T23:58:27.427722Z",
  "invited_at": "2024-10-30T23:58:27.427722Z",
  "rbac_group_ids": [
    "string"
  ],
  "role": "admin",
  "status": "pending",
  "type": "invite"
}
```

Most values are strings. The two exceptions in the example are `created_by`, a nested object, and `rbac_group_ids`, an array.